**Q: During ip-legal onboarding Claude suggests things to try next. I gather it's supposed to confirm those features exist first. Correct?**

Correct. The cold-start-interview skill, which handles setup for the ip-legal plugin in Anthropic's claude-for-legal repository, lists this among its failure modes to avoid: "Don't promise things the other skills can't deliver." The instruction that follows is for Claude to check what skills exist in the plugin before offering them.

The interview proposes starter skills after it writes your practice profile, the document describing your IP practice. The check is there so that an offer made at that point matches something the ip-legal plugin's other skills can actually do.